Scripts can be stored in a Claude Code skill folder alongside the skill's `SKILL.md` file. Claude executes them instead of loading their contents into context. This lets a skill carry its own tooling. A verification skill, which checks Claude's finished work, can for example include a `check.sh` script that runs all of its gates, the checks a change has to go through.